What should a payroll app write back when its agent's pause is over? The developer has been improvising a different sentence each time while month-end calculations run.

For async tools on the Claude Messages API, Anthropic recommends fixed `content` for the `tool_result` that answers a `wait` call from a model such as `claude-opus-5-6`. The wording tells Claude how the wait ended, and the API doesn't check it. The choice depends on the message that carries the answer:

- It has a late result (a follow-up result for an earlier call), running or final: `A result arrived.`
- It has none and leaves a call running: `No news. The wait ended after {seconds} seconds.`
- It has none and leaves no call running: `No call is running.`

`{seconds}` is the number of whole seconds that the app held the call unanswered, or `0` if it didn't hold it.

```json
{ "type": "tool_result", "tool_use_id": "toolu_02", "content": "No news. The wait ended after 300 seconds." }
```